A session budget in Claude Managed Agents is create-only, meaning that this spend cap has to be included when the session is created. Trying to add one later to a session that started without it returns a 400. For a session that does have a budget, updates accept exactly two changes: the cap can be given a new value, or the budget can be removed.